**Need to know who added a given connector and which tools it restricts. API call?**

Use `GET /v1/organizations/connectors/{connector_id}`, filling the placeholder with the connector's `id`. To cover every connector, call `GET /v1/organizations/connectors`, whose results also include any connectors that Anthropic added. Each connector shows whether it's on, which tools it restricts, and who added it.

```bash
curl --fail-with-body -sS \
  "https://api.anthropic.com/v1/organizations/connectors/$CONNECTOR_ID" \
  -H "x-api-key: $ANTHROPIC_COMPLIANCE_ACCESS_KEY" \
  -H "anthropic-version: 2026-10-21" \
  -H "anthropic-beta: ce-connectors-2026-09-16"
```

Both paths are in the Admin API's Connectors API, a beta for Claude Enterprise that excludes organizations with HIPAA readiness enabled. Your Compliance Access Key needs `read:compliance_org_data`, the Compliance API must be on, and omitting the beta header produces a 404.